# Fullscreen rendering in the Claude Code CLI

The Claude Code CLI can draw its interface in two ways: the classic renderer and fullscreen rendering. Fullscreen rendering is the alternative path, and it is a research preview, so its behavior may change based on feedback. It removes flicker, holds memory usage flat as a conversation grows long, and adds mouse support.

**How it draws.** Fullscreen rendering puts the interface on the terminal's alternate screen buffer, the same surface that `vim` and `htop` use. Only the messages visible at that moment get rendered. As a result, each update sends less data to the terminal.

**Where it matters.** The improvement is easiest to see in terminal emulators where rendering throughput is the bottleneck. The VS Code integrated terminal, tmux, and iTerm2 are examples. Two symptoms point to this mode as the fix:

- The terminal's scroll position jumps to the top while Claude is working.
- The screen flashes as tool output streams in.

**How you control it.** The `/tui` command, typed inside a Claude Code conversation, has three forms:

| Command | Effect |
| :- | :- |
| `/tui fullscreen` | Saves the `tui` setting and relaunches into fullscreen rendering |
| `/tui default` | Switches back to the classic renderer |
| `/tui` | Prints which renderer is active |

A developer whose VS Code terminal flashes during a long run of tool output could run `/tui` to confirm that the classic renderer is in use, then run `/tui fullscreen` to switch.